Priya in treasury publishes the company's month-end exchange rates in a spreadsheet, and every entity is expected to use those figures. An accountant about to reconcile intercompany balances in Claude Cowork wonders how to be sure the conversion to dollars follows Priya's sheet.

The approach is to supply the reference data himself. He puts the FX rate sheet, for example fx-rates-mar-2026.xlsx, in the working folder that Cowork reads from, beside the two subledger exports. His prompt says "Normalize FX to USD at the month-end rate." Cowork then reads the month-end rate from the file he trusts, not from a number it looked up. If the rate sheet lives in a shared close folder, the optional Google Drive connector can read it from there; connectors are set up under Customize → Connectors in Cowork.